Usage limits in Claude and Claude Code stay the same after a Max, Ultra, or Team subscriber claims the plan's monthly API credits, so the place to look for the credits is the Claude Console. There, the amount and the date on which it expires are displayed on the Billing page (`platform.claude.com/spending/billing`), in the section named **Promotional credits**.